Keeping code and credentials protected across the whole workflow is the purpose that Anthropic gives for routing Claude's Git interactions through an intermediary when coding tasks run in the cloud. By Anthropic's account, this limits Claude to repositories that have been authorized. The intermediary is a secure proxy service, and it is part of Claude Code on the web, the feature later renamed cloud sessions.